**Tracing who made a memory change on Amazon Bedrock**

Each memory version in the beta Claude API on Amazon Bedrock records who made one change to a memory. The example version returned by Retrieve a Memory Version attributes its change to a `"session_actor"`, identified by a `sesn_...` value in `session_id`, a `sthr_...` value in `session_thread_id`, and a `sevt_...` value in `tool_use_id`. Those three IDs and the `type` are nested in an object named `created_by`:

```json
"created_by": {
  "session_id": "sesn_011CZkZAtmR3yMPDzynEDxu7",
  "session_thread_id": "sthr_011CZkZVWa6oJjw1rgXZpnBt",
  "tool_use_id": "sevt_011CZkZHLu7fYzm1hXNPeRjv",
  "type": "session_actor"
}
```